**Welcome note for a new teammate: our Rust service and Claude**

Before you clone the repository, check your machine. We call the Claude API through Anthropic's official Rust SDK, the `anthropic` crate, which builds only with Rust 1.94.1 or later and with a C compiler installed.

Look at the version number whenever you add the dependency to a new project. Anthropic's own SDK begins at 0.1.0. Releases numbered 0.0.x under the same crate name come from a community project, and their interface is different. Cargo falls back to one of them when either your toolchain or the `rust-version` declared by the project is too old. If you see 0.0.x, remove the crate, update whichever of the two is behind, and add it a second time:

```bash
cargo remove anthropic
# update the toolchain or rust-version
cargo add anthropic
```

Treat upgrades as real work. The SDK is in beta, so a step as small as 0.1 to 0.2 is allowed to change the interface.

In our code you will find the client constructed once, at startup, and cloned wherever it is needed. Please keep to that pattern. `Client::from_env()?` is the constructor that takes no arguments, and `Client::new(key)` is the one to use when you hold the key yourself and want to pass it explicitly.

When you wonder whether the SDK has a method for something, open the installed crate's source under `~/.cargo/registry/src/`. The file `api.md` there lists every method, and the `examples/` directory holds complete programs that you can read from top to bottom.